**Credentials in the openshell-policy reference design**

The openshell-policy reference, in `managed-agents/self-hosted-sandboxes/openshell-policy` of anthropics/claude-quickstarts, runs the tools of each Claude Managed Agents session in an NVIDIA OpenShell sandbox. It proves every sandbox's policy against a ceiling, a signed file stating the most network access a kind of agent may hold. Credentials are not yet part of that proof.

According to the reference's ARCHITECTURE.md, the supervisor in OpenShell 0.1.2 can already inject credentials at egress. Providers attach to a sandbox, and `credential_binding` ties an endpoint to a provider. Placeholders are rewritten in headers and query strings, and optionally in bodies and WebSocket messages. The supervisor also handles SigV4 re-signing and OAuth token grants, including token exchange with its SPIFFE JWT-SVID. When a supervisor cannot enforce endpoint bindings, the gateway withholds static credentials from it.

The reference uses none of this. Its dispatcher does not attach a provider per sandbox from a secret store, and its ceilings do not say which credentials may bind to which hosts. Whether `openshell-prover` models `credential_binding` is still to be checked, so a rule that sets the field should be treated as unproved. The instruction in the meantime is to keep secrets out of a sandbox's environment and files.

Two other limits bear on secrets. A proof shows that a policy stays inside a boundary and is silent on how allowed requests are used: query strings, headers and bodies lie outside it, as does everything after a WebSocket upgrade, when OpenShell relays bytes uninspected and logs no further decisions. Sub-agents also share their session's sandbox, token and policy, so different trust levels need different sessions and profiles.